A translation bureau has an agent that writes subtitle files for client videos, and the project page should display only the files tied to a single job. Each job is one session in Claude Managed Agents, the beta product that gives an agent its own container per session for commands and file operations.

The call that fits is `files.list` in the Claude Files API, filtered by `scope_id` set to the session's ID. The Files API has left beta and needs no beta header in general, but this filtered listing is the exception: it requires `managed-agents-2026-04-01`. The SDK's `client.beta.files` namespace does not add that header, so the bureau's TypeScript code passes it:

```typescript
const files = await client.beta.files.list({
  scope_id: session.id,
  betas: ["managed-agents-2026-04-01"],
});
```